Nobody at a cinema chain looks at audience surveys until Monday, yet the pipeline that sorts comments by theme calls Claude Haiku 4.5 one request at a time at full price. The developer would also like a single, very long annual report at the end.

The Message Batches API suits the sorting. Batch requests to Claude Haiku 4.5 get a 50% discount on both input and output, which turns the base $1 and $5 per million tokens into $0.50 and $2.50.

The giant report is a different matter. The beta header `output-300k-2026-03-24` allows up to 300k output tokens on the Message Batches API, but only for certain models, and Claude Haiku 4.5 is not among those listed. Its stated max output is 64K tokens on the synchronous Messages API. Claude Haiku 5.5, the current Haiku model, is listed for the header.